An agent at a genealogy site has spent an hour grinding through a parish-record archive that turned out to be a duplicate. The developer's habit so far has been to restart the whole server process that runs the agent's tools.

Claude Managed Agents offers a narrower control for self-hosted environments, in which your own worker claims work items and executes the tools. The `stop` call halts one work item. It takes two identifiers, the work ID and the environment ID, and returns `work.state`. In the Python SDK:

```python
import anthropic

client = anthropic.Anthropic()
client.beta.environments.work.stop(work_id, environment_id=environment_id)
```

The REST form is `POST /v1/environments/{id}/work/{work_id}/stop`, sent with the `managed-agents-2026-04-01` beta header. Authentication uses `x-api-key`, not the environment key. This script belongs on a machine other than the worker host, because an API key set on that host is exposed to agent tool calls.